A geometry tutor streams proofs from `claude-opus-5-5` line by line. Whenever an unfinished proof is picked up again, the student sees the last step printed a second time.

The Resumable Messages beta (header `resumption-2026-10-08`) gives the app a marker for this. In a stream, a delta, meaning one incremental piece of a block, can carry `replayed: true`. The flag guides what appears on screen and nothing else, so the tutor treats display and block assembly as two jobs:

- **Display:** skip a delta with `replayed: true` when the student has already seen that output. If the output wasn't shown yet, there is no reason to skip it.
- **Block assembly:** apply every delta, flagged or not.

Filtering replayed deltas out before assembly would break the second rule, so the check belongs only in the rendering code.